**Q: People keep telling me to make my Claude prompts "clear." That feels like empty advice. What does it actually involve?**

Anthropic's "Building with the Claude API" course gives the word a concrete meaning with three parts:

- Use simple language that anyone can understand.
- State exactly what you want, without beating around the bush.
- Lead with a straightforward statement of Claude's task.

You can use those three points as a checklist for the first line of a prompt. Ask whether an ordinary reader would understand the words, whether the line names the thing you want, and whether the task appears at the start. A prompt that wanders through background before reaching the request misses the third point, even if every word in it is simple.